`requestedSchema` is the field of `ElicitRequestFormParams` that defines the form in a Model Context Protocol (MCP) form-mode elicitation, where a server asks the user for non-sensitive information via the client with `elicitation/create`. In the 2026-07-28 specification it is a restricted subset of JSON Schema. It carries `type: "object"`, a `properties` map whose values are `PrimitiveSchemaDefinition` entries, an optional `required` array of strings and an optional `$schema` string. Only top-level properties are permitted; nesting is not allowed.

```ts
requestedSchema: {
  $schema?: string;
  type: "object";
  properties: { [key: string]: PrimitiveSchemaDefinition };
  required?: string[];
};
```